**Timeline of an escape in Claude for Manufacturing**

An escape is the case where suspect parts are at or past a customer. The Claude for Manufacturing plugin measures how long it takes to get from detecting one to issuing a request for quotation (RFQ), and calls this Chain 5's escape-to-RFQ metric. No single skill controls the whole window.

1. **The finding is made.** The `ncr-writeup` skill captures it in a nonconformance report (NCR). The NCR's `found_at` value does not start the window.
2. **The parts are located.** If the ERP (NetSuite or Infor M3) is unavailable, the workbook can still supply on-hand inventory, but it cannot supply in-transit or at-customer quantities. The skill then asks about shipments and marks those two locations unverified until confirmed.
3. **The escape is detected.** When containment first places parts at or past a customer, the skill stamps `escape_detected_at` on the NCR. The window opens at this moment, which cannot be reconstructed afterwards.
4. **The notification is drafted.** The draft runs against the customer's contractual clock, and a person sends it. Where the contractual terms are not available, the draft carries no computed deadline; the skill asks where the terms are recorded and does not guess a window.
5. **The cause is determined to be the supplier's.** The `root-cause-capa` skill carries `escape_detected_at` forward onto the supplier-caused flag. The first segment of the metric ends here. Within it, `ncr-writeup` owns detection and containment speed, alongside the investigation time of `root-cause-capa`.
6. **The RFQ is issued.** The second segment, from the supplier-caused determination to the RFQ, belongs to `supplier-quote-request`.